Greta tests firmware update servers on an isolated lab network where the staging API speaks plain HTTP. In Claude Code's sandbox her API token is replaced by a placeholder, and the staging server rejects each call because the placeholder is never swapped for the real value.

By default, Claude Code performs `mask` substitution only on TLS-terminated HTTPS. The Boolean setting `sandbox.credentials.allowPlaintextInject`, default `false`, extends it to plain HTTP requests when set to `true`. It can go only in user or managed settings, so Greta edits `~/.claude/settings.json`:

```json
{
  "sandbox": {
    "credentials": {
      "allowPlaintextInject": true
    }
  }
}
```

The setting carries a real risk. On plain HTTP the upstream identity is unverified and the credential travels in cleartext, so it should stay off outside trusted test networks. Greta's lab qualifies, and she sets it back to `false` when she leaves that network.